**Q: I picked "No extra cost" in `/claude-api latency-optimize`, so anything that costs money is off the table, right?**

Not quite. The "no extra cost" limit applies to the total cost per task of your Claude application, not to each individual change. A paid latency lever, meaning a change that buys speed with money, may still be tried when it is paired with savings that could bring the total back to today's cost or lower. A smaller model and fewer output tokens are two examples of such savings.

The pairing counts only if its measured total stays within the limit and quality holds. Only the most promising pairings are tried, inside the testing budget you approved. Otherwise, the workflow describes the lever along with its price.